Anthropic's algorithmic-art skill rules out static images and templates as the target of the algorithmic philosophy, the written aesthetic movement that Claude creates first. The philosophy must guide the next version, which receives it and writes the p5.js code, to express ideas algorithmically. The skill, published in the anthropics/skills GitHub repository, states the principle behind this in one sentence: "Beauty lives in the process, not the final frame."